Microsoft Foundry (hosted on Azure) has the shortest model list of any platform for Claude's computer use tool, which operates a desktop over the Messages API. Seven models are available outside beta: Claude Opus 5.5, 5 and 4.8, Claude Sonnet 5.6, 5.5 and 5, and Claude Haiku 5.5. Claude Haiku 4.5 is in beta. The list has no Claude Fable model, no Claude Mythos model and no Claude Opus 5.6. Microsoft Foundry (hosted on Anthropic) differs here: it lists Opus 5.6 along with Fable and Mythos in versions 5.2, 5.1 and 5.